# Review of a rollout plan for Claude Desktop on 3P

The plan under review deploys Claude Desktop on third-party (3P) to Macs and Windows PCs. It uses MDM (mobile device management) policy together with a bootstrap server, which is a server that the app fetches its configuration from.

**Plan: "Split macOS keys between the machine profile and the user profile."**
Change this. The app reads `/Library/Managed Preferences/com.anthropic.claudefordesktop.plist` for the machine and `/Library/Managed Preferences/<user>/com.anthropic.claudefordesktop.plist` for the user. With two managed profiles, every key belongs in the machine profile. The local configuration is separate, in `~/Library/Application Support/Claude-3p/configLibrary/`.

**Plan: "Put shared Windows settings in `HKLM` and per-user overrides in `HKCU`."**
The overrides won't apply. Policy under `HKLM\SOFTWARE\Policies\Claude` makes the app ignore `HKCU\SOFTWARE\Policies\Claude` entirely, since the hives are never merged. Local Windows configuration is stored apart from both, in `%LOCALAPPDATA%\Claude-3p\configLibrary\`.

**Plan: "Keep defaults in the profile and return only the differences from the bootstrap server."**
This loses settings. An available bootstrap response is the effective configuration, and a key that the server can set but omits counts as unset. The profile's value isn't inherited, so return the complete set.

**Plan: "Serve all keys from the bootstrap server."**
Two exceptions apply. Keys that the configuration reference labels **MDM only** are ignored in a response, so set them in the profile or the local file. In addition, where a profile sets only the group called app-behavior keys, the app takes certain keys from the profile alone and discards the response's values for them.